**Encoded documents and their MIME type**

When a document in a deployment's initial user message is supplied as encoded data, Terraform reports two things about it: the base64-encoded data itself and a MIME type such as "application/pdf". The first is the `data` string and the second is `media_type`, and neither is writable here. They belong to the `base64` source under `initial_events.user_message.content.document.source`, part of the `anthropic_beta_deployment` data source in the `anthropics/anthropic` provider.

```text
initial_events.user_message.content.document.source
  base64
    data
    media_type
```